**`allowedWorkspaceFolders` and saved tool results**

`allowedWorkspaceFolders` is a Claude Desktop setting that lists the folders allowed for Claude's work. For third-party deployments, v6.6395.0 (2026-11-17) changed how it behaves in local Code sessions. Claude became able to use the Read tool on a long tool result that its own session saved, even though that file lies outside the listed folders.